A customer-managed key is an encryption key that your organization controls and attaches to a Claude workspace, including in setups with Enterprise Frontier Safeguards (EFS, in beta). Attaching the key has two consequences: it turns off some features, and it is permanent. Check which features are turned off before you attach the key, since the attachment cannot be undone afterward.